Code that needs to record precisely what Claude Code's auto mode classifier denied can read it from a field named `tool_input`. The accompanying `reason` field comes without the `Auto mode:` prefix seen in denial notices, and it carries wording like `Blocked by classifier` in place of `No reason provided`. Both fields are delivered to a `PermissionDenied` hook, which is what you add to capture denials programmatically.